**When Default escapes the model allowlist**

An `availableModels` allowlist in Claude Code restricts the models a user can name, yet under the standard prefix matching the `/model` picker's **Default** choice may land on a model the list doesn't include. Closing that gap takes `"enforceAvailableModels": true`, supported from Claude Code v2.1.175. Left at its default of `false`, this Boolean changes nothing about how **Default** resolves. It also needs a list to enforce: with `availableModels` empty or missing, turning it on does nothing.